Which credentials a developer uses in Claude Code determines whether Anthropic's zero data retention terms reach that work. API keys from an organization bound by Anthropic's Commercial Terms of Service qualify, while a consumer Claude account does not. Even with qualifying keys, turning on metrics logging means that productivity data, usage statistics for example, can be kept, because that data is exempted. The arrangement that works this way is Legacy ZDR, short for legacy zero data retention. It does not extend to Claude Code on Claude Enterprise, which is handled by a different ZDR offering.